# A pairing session: starting a computer toolset class in TypeScript

Two developers sketch a driver for the computer use tool, using the beta computer toolset in the Anthropic TypeScript SDK. A driver is a subclass with one method per desktop tool.

**Ravi:** I have a VNC wrapper called `Display`. Where does it go?

**Noor:** Inside your subclass. Accept it in the constructor and forward the toolset options to the parent.

```typescript
import {
  BetaAbstractComputerToolset20260801,
  type BetaComputerToolsetOptions,
  type BetaScreenshotResult,
  type BetaToolsetCallContext
} from "@anthropic-ai/sdk/helpers/beta/toolsets";
import type { BetaComputerScreenshotInput } from "@anthropic-ai/sdk/resources/beta";

class MyDesktop extends BetaAbstractComputerToolset20260801 {
  constructor(
    private display: Display,
    options: BetaComputerToolsetOptions = {}
  ) {
    super(options);
  }

  protected override async screenshot(
    ctx: BetaToolsetCallContext,
    input: BetaComputerScreenshotInput
  ): Promise<BetaScreenshotResult> {
    return { data: await this.display.pngBase64(), mediaType: "image/png" };
  }
}
```

**Ravi:** A screenshot takes no arguments. Why does it have an input type?

**Noor:** Every tool has one, even the four with no fields, which are `screenshot`, `cursor_position`, `left_mouse_down` and `left_mouse_up`. All of them come from `@anthropic-ai/sdk/resources/beta`. A Python driver imports them from `anthropic.types.beta`.

**Ravi:** Our style guide prefers arrow-function fields. Can I write `left_click = async (ctx, input) => ...`?

**Noor:** Not for tools. Declare each one as a class method, like `protected override async left_click(ctx, input)`.

**Ravi:** Does the picture I return matter beyond showing the screen?

**Noor:** It defines the coordinate system. The points that arrive in later calls are pixel positions in that image. When you add `cursor_position`, have it return `{ x, y }`, typed as `BetaComputerCursorPositionResult`.

**Ravi:** And then I convert the object into a tool definition?

**Noor:** There's no conversion. Construct it with `new MyDesktop(display)`, call the instance `desktop`, and pass `tools: [desktop]` to `client.beta.messages.toolRunner`, next to a supported model such as `claude-opus-5-6`.